The founder of a small hardware company has a meeting booked with a patent attorney and wants it to move quickly. He has no legal training and is unsure what to bring.

When the configured Role is Non-lawyer, the `/ip-legal:fto-triage` skill in Anthropic's claude-for-legal ip-legal plugin tells Claude to generate a 1-page brief for the attorney. The skill is a freedom-to-operate (FTO) triage, a first look at potentially blocking patents, and the brief is meant to cut the time the conversation takes. It covers:

- the product description
- the jurisdictions in scope
- the search run, and what wasn't searched
- the patents surfaced, with their claim-chart first-pass reads (element-by-element comparisons of each independent claim against the product)
- the open questions
- the three questions to ask the attorney

The founder carries that page to the meeting, and the attorney does the evaluation.